A platform that makes Claude API requests on behalf of its own end customers can register each customer and receive an identifier for them. That identifier goes on later requests made for the same customer. Registration happens through the Create User Profile operation, which is a POST to `/v1/user_profiles`. The call may carry an `anthropic-workspace-id` header and an `anthropic-version` header, though neither one is required.